`cache_control` breakpoints are limited to 4 on a Messages API request that has the `thread` field, which belongs to the message threads beta (header `message-threads-2026-08-12`). A fifth breakpoint returns a 400 with the code `thread_unsupported_request`. The top-level `cache_control` counts as one of the 4. Breakpoints that the create request set in `system` and `tools` count again on every continue request, although a continue request doesn't send those fields.